On a shared admin machine, the operator of an airport parking-reservation service needs to give a Kubernetes deployment of self-hosted Claude Managed Agents its SMTP password without the text landing in shell history.

He runs this command alone, types the password, and presses Enter:

```bash
IFS= read -rs SMTP_PASSWORD
```

Next he writes it into the Secret and clears the variable:

```bash
[ -n "$SMTP_PASSWORD" ] && printf '{"data":{"CMA_MAIL__PASSWORD":"%s"}}' "$(printf %s "$SMTP_PASSWORD" | base64 | tr -d '\n')" \
 | kubectl -n cma-server patch secret cma-server-keys --type merge --patch-file /dev/stdin
unset SMTP_PASSWORD
```

The patch keeps the other keys in `cma-server-keys`, and the word `patched` in the output means it worked. If `server.secretName` is set, that name replaces `cma-server-keys`. If the values file has `earlierNames: true`, the earlier object names apply. The server then needs a restart.